A multi-line status line in Claude Code comes from a script that prints more than one line. The status line is the bar at the bottom of the interface that shows your script's stdout, and each `echo` or `print` statement displays as a separate row. This Bash script, which parses the JSON input with `jq`, produces two rows:

```bash
#!/bin/bash
input=$(cat)
MODEL=$(echo "$input" | jq -r '.model.display_name')
DIR=$(echo "$input" | jq -r '.workspace.current_dir')
echo "[$MODEL]"
echo "${DIR##*/}"
```